A radio producer interviews guests over video calls but broadcasts only the sound. His colleague on the web team wants the picture as well. Both ask which file from the recording they should take.

The file types reference of the Zoom plugin for Claude, in its Recording & Transcription guide, separates the two. For Zoom cloud recordings, the M4A file type, with the extension .m4a, is the audio-only recording, which suits the producer. The MP4 file type, with the extension .mp4, is the video recording, showing active speaker or gallery view, and the guide notes that it includes audio.

In code, the guide tells them apart by `file.file_type`:

```javascript
case 'M4A':
  await saveFile(file, 'audio');
  break;
case 'MP4':
  await saveFile(file, 'video');
  break;
```